**Q: I just want to go back to normal Claude Desktop from third-party mode. Do I have to delete everything first?**

No deletion is needed. To leave Claude Desktop on third-party (3P) and return to standard Claude Desktop with your data intact, click **Or sign in with Claude.ai** on the sign-in screen. If your organization uses the Enterprise Admin Console, the option to click is **Return to Claude.ai sign-in** instead. If you also want to remove the 3P configuration that was authored locally on the device, delete the `configLibrary/` directory. A full reset is a different procedure, and it deletes conversation history that can't be recovered unless it came from an SSH remote session or was exported or copied.